# Choosing a side for service account workspace membership (Anthropic Python SDK, beta)

The Anthropic Python SDK reaches the link between a service account and a workspace from two directions, both under the beta namespace `client.beta.organization`. Either route represents the membership with the same type, `BetaServiceAccountWorkspaceMember`.

**You hold a service account ID.** Use `client.beta.organization.service_accounts.workspaces`, which has three methods:

- `list(service_account_id, **params)` sends GET /v1/organizations/service_accounts/{service_account_id}/workspaces and returns `SyncPageCursor[BetaServiceAccountWorkspaceMember]`.
- `add(service_account_id, **params)` POSTs to that path and returns `BetaServiceAccountWorkspaceMember`.
- `remove(workspace_id, *, service_account_id)` sends DELETE /v1/organizations/service_accounts/{service_account_id}/workspaces/{workspace_id} and returns `WorkspaceRemoveResponse`.

**You hold a workspace ID.** Use `client.beta.organization.workspaces.service_accounts`, which has five:

- `list(workspace_id, **params)` is a GET and `add(workspace_id, **params)` is a POST on /v1/organizations/workspaces/{workspace_id}/service_accounts. The list comes back as `SyncPageCursor[BetaServiceAccountWorkspaceMember]`.
- `retrieve`, `update` and `remove` take `(service_account_id, *, workspace_id)` and act on /v1/organizations/workspaces/{workspace_id}/service_accounts/{service_account_id}.
- `add`, `retrieve` and `update` return `BetaServiceAccountWorkspaceMember`, and `remove` returns `ServiceAccountRemoveResponse`.

**You need to read or edit one membership.** Go through the workspace, because only that side has `retrieve` and `update`.

The argument order flips between the two sides. When a method takes two IDs, the child ID is positional and the parent ID is keyword-only, so the parent changes with the route. With `client` as an SDK client instance:

```python
org = client.beta.organization

# Parent is the service account
org.service_accounts.workspaces.remove(workspace_id, service_account_id=service_account_id)

# Parent is the workspace
org.workspaces.service_accounts.remove(service_account_id, workspace_id=workspace_id)
```

The `list` and `add` methods differ from this pattern: they take the parent ID as their positional argument.